A branch has been pushed from a Claude Managed Agents (beta) session, yet no pull request follows. One explanation is that the session only mounts the repo. Reading files, editing them and running `git` are the limits of what a `github_repository` resource supplies. Pull request creation depends on a second capability: access to the GitHub MCP server, whose `create_pull_request` tool opens the PR.